**Where Claude Code records that you trusted a folder**

Trusting a project folder in Claude Code, or changing a global config option through `/config`, causes Claude Code to update a file in your home directory. The same file keeps account details, UI toggles and the Model Context Protocol (MCP) servers that are personal to you, and each session reads it on starting. Its path is `~/.claude.json`.